The **Connect** button on a custom connector starts the end-to-end test of a Claude Enterprise MCP tunnel deployed with Docker Compose. A custom connector is the claude.ai entry that points to one MCP server behind the tunnel. A member of the organization opens their connector settings in claude.ai, finds the connector, and clicks **Connect** to sign in. After sign-in, that member asks Claude to use one of the connector's tools, which sends a real tool call through the tunnel.